A Code scheduled task that's missing after a Claude Desktop on third-party (3P) import is recovered through its folder. The user copies the folder to the new device, trusts it, and imports the file again. If the task still doesn't appear, the user creates it again. Windows has an exception: a task whose folder is on a mapped network drive doesn't move, so the user asks an administrator to copy the data or recreates the task.